# How to verify a Claude Tag identity token

A gateway connected through Claude Tag's Federated agent access receives a JSON Web Token (JWT) in the `Authorization: Bearer` header and verifies it directly. Start from a maintained JWT or OpenID Connect (OIDC) library for your language, then confirm that your service performs each of these five checks.

1. **Verify the signature.** Use a key from Anthropic's JSON Web Key Set (JWKS) at `https://identity.anthropic.com/agents/jwks.json`. Allow ES256 and no other algorithm, so a token with `alg` set to `none` fails too.
2. **Match the issuer.** `iss` must equal `https://identity.anthropic.com/agents` exactly, with the `/agents` path included.
3. **Match the audience.** `aud` must be the value registered for the destination, whether that is a gateway, a cloud provider or an authorization server. Turn on the issuer and audience options explicitly, because most libraries test these two claims only when configured to.
4. **Test the expiry.** `exp` must lie in the future. Tolerate clock skew of up to 60 seconds.
5. **Test the subject yourself.** Libraries leave this step to you. The strongest rule accepts only the full `sub` values of your own agents, and a gateway's list must also include the **Control subject**. The minimum rule requires `sub` to start with your organization's **Subject prefix**, or `tenant` to equal your organization ID.

Step 5 matters because a single issuer signs tokens for every Claude Tag organization. Passing the first four checks does not establish which organization a token belongs to.

One failed check is enough to reject the token. Answer with a generic 401, and keep the token out of the response.